Duvo's AI agents operate enterprise systems through their actual interfaces, not through APIs that may not exist. Ondrej Romancov, Head of Product Engineering at Duvo, credited two Claude capabilities: "Claude's computer use and MCP integrations are what made this technically possible." MCP stands for Model Context Protocol. Romancov added, "Before that, the heterogeneity of enterprise stacks was an unsolvable problem for automation."